Idriss Benguezzou, a French industrial-software engineer, co-built the factory-maintenance project ARIA (Adaptive Runtime Intelligence) for the Built with Opus 4.7 hackathon. Anthropic's June 15, 2026 article on the winners reported what he intended to do next. He planned to fold three parts of ARIA into his own industrial IoT platform: its agent architecture, its KB schema and its signal pipeline. His credits were to go toward more building and experimentation.